The Excel Analysis Skill is one of Anthropic's examples of an Agent Skill with an effective `description`, the frontmatter field that Claude uses to select a Skill. Its first sentence lists capabilities: analysis, pivot tables and charts. Its second sentence lists trigger terms, and one of them is the file extension `.xlsx`.

```yaml
description: Analyze Excel spreadsheets, create pivot tables, generate charts. Use when analyzing Excel files, spreadsheets, tabular data, or .xlsx files.
```